A developer building a travel-planning assistant wants old itinerary discussion summarized and the last exchanges preserved. She has added a beta flag to the summarizing call and wonders whether the next chat call needs it too.

It does. Keep-tail compaction on the Claude API, which summarizes older turns and resends recent ones verbatim, is in beta under the header `compact-2026-09-04`. Both requests carry that header: the compaction request, and the following one that sends the returned summary block plus the kept turns. In the Python SDK, both go through `client.beta.messages.create`. Here `older` holds the messages before the cut, and `history` holds the block, the kept turns and the new user message:

```python
summary = client.beta.messages.create(
    model="claude-opus-5-6",
    max_tokens=16000,
    betas=["compact-2026-09-04"],
    messages=older,
    compaction={"type": "summarize"},
)

response = client.beta.messages.create(
    model="claude-opus-5-6",
    max_tokens=8192,
    betas=["compact-2026-09-04"],
    messages=history,
)
```